**A big batch of attachments made everything get stored again**

Ben's grant-writing assistant runs on the Messages API with automatic caching, turned on by a top-level `cache_control` field. It worked well until a user attached 25 documents to one message. On that turn the `usage` field showed `cache_read_input_tokens` falling, and the whole conversation was written to the cache again.

The API looks for cached text only among the last 20 content blocks in a request. Each document is one block, and Claude's previous reply and the user's new question also count toward the 20. A request that adds 20 or more blocks pushes the previous turn's cached text too far back to be found, so the API caches everything again.

Ben can fix this by also adding `cache_control` to Claude's previous reply, or to the user's previous message when that reply alone has 20 or more blocks.